**Q: I assumed the research demo in `anthropics/claude-agent-sdk-demos` launches all of its agents at the same moment. Is that how it works?**

No, the Multi-Agent Research System (the `research-agent` demo) runs as a pipeline with ordered stages. First, the Lead Agent, which coordinates the run, breaks your request into 2-4 subtopics. It then spawns Researcher subagents in parallel to search the web, and each Researcher saves its findings to `files/research_notes/`. Next the Lead Agent spawns a Data Analyst, which extracts metrics and generates charts in `files/charts/`. Finally it spawns a Report Writer, which creates the final PDF report in `files/reports/`. The parallel part is the research stage, while analysis and report writing come after it in that order.